`<a:tr>` is a table row in PowerPoint's OOXML markup, and its `h` attribute gives the height in the length unit EMUs. The pitch-deck skill's PowerPoint XML Reference (anthropics/financial-services) shows each cell as an `<a:tc>` holding an `<a:txBody>` and an `<a:tcPr>`. The text body contains `<a:bodyPr/>`, `<a:lstStyle/>` and `<a:p>` paragraphs of `<a:r>` runs, each with `<a:rPr>` and `<a:t>`. Text columns use `<a:pPr algn="l"/>` for left alignment, and numeric columns use `<a:pPr algn="ctr"/>` for centering.

```xml
<a:tr h="370840">
  <a:tc>
    <a:txBody>
      <a:bodyPr/>
      <a:lstStyle/>
      <a:p>
        <a:pPr algn="l"/>
        <a:r>
          <a:rPr lang="en-US" sz="1000" b="0"/>
          <a:t>Grand View Research</a:t>
        </a:r>
      </a:p>
    </a:txBody>
    <a:tcPr/>
  </a:tc>
</a:tr>
```